**Why a pattern like `"eng-*"` doesn't suit the top role**

One role on a self-hosted Claude Managed Agents server can launch a session using any user's vault, so a group that receives it must be trusted with the MCP tokens of all users. Name each such group exactly in the `roles` mapping, as with `cma-admins`, and avoid a pattern such as `"eng-*"` for it. The role in question is `admin`.